**`Cancel` and `Delete` on `client.Beta.Messages.Batches`**

`client.Beta.Messages.Batches.Cancel` and `client.Beta.Messages.Batches.Delete` are two distinct beta methods in Anthropic's Go SDK. `Cancel` calls POST /v1/messages/batches/{message_batch_id}/cancel with an `anthropic.BetaMessageBatchCancelParams` argument and returns `*anthropic.BetaMessageBatch`. `Delete` calls DELETE /v1/messages/batches/{message_batch_id} with an `anthropic.BetaMessageBatchDeleteParams` argument and returns `*anthropic.BetaDeletedMessageBatch`. Each takes the batch ID as the string after the context.

```go
// cancelBody: anthropic.BetaMessageBatchCancelParams
// deleteBody: anthropic.BetaMessageBatchDeleteParams
batch, err := client.Beta.Messages.Batches.Cancel(ctx, messageBatchID, cancelBody)
deleted, err := client.Beta.Messages.Batches.Delete(ctx, messageBatchID, deleteBody)
```